Data events, in AWS CloudTrail terms, are how Claude Platform on AWS classifies inference, batch, file, skill, model, user profile, and usage and cost report operations. Claude Managed Agents operations belong here too, with vaults and webhooks as the exceptions, since those two are Management events. Logging Data events takes explicit data event logging configuration, and that logging adds CloudTrail charges.